**Q: I'm new to this and just finished writing my browser driver class. What's the shortest way to let Claude use it from TypeScript?**

Use the Anthropic TypeScript SDK's beta tool runner with the browser toolset (`browser_toolset_20260801`). Construct your driver with its options, list it in `tools`, iterate over the runner, and close the browser in a `finally` block. `MyBrowser`, `examplePolicy` and `backend` below are your own code: the SDK ships no driver and no URL policy.

```ts
import Anthropic from '@anthropic-ai/sdk';
import { MyBrowser, examplePolicy } from './my-browser';

const browser = new MyBrowser(backend, { urlPolicy: examplePolicy(['example.com', 'iana.org']) });
try {
  const runner = new Anthropic().beta.messages.toolRunner({
    model: 'claude-sonnet-5-6',
    max_tokens: 1024,
    tools: [browser],
    messages: [{ role: 'user', content: 'Open example.com and tell me the page heading.' }],
  });
  for await (const message of runner) console.log(message);
} finally {
  await browser.close();
}
```

The `finally` block is needed because the runner never closes the browser for you.